**Q: Didn't Jane Street measure a 50% productivity gain across the whole firm from using Claude?**

Not quite. The figure in Anthropic's Jane Street case study is one researcher's estimate, not a firm-wide measurement. That researcher estimated completing about 50% more analysis than they had a year earlier. The case study describes the effect as more studies, tested faster. The estimate appears as an example of higher research throughput at the trading firm, where researchers supervise teams of agents that analyze code, monitor training runs and process results, and where experiments that once needed constant supervision run on their own over a weekend.